**Return types for the tool methods in a TypeScript computer toolset driver?**

In a subclass of the beta `BetaAbstractComputerToolset20260801` class (Anthropic TypeScript SDK), every tool is a `protected override async` method with the parameters `(ctx: BetaToolsetCallContext, input)`. The return value depends on the tool. `screenshot` resolves to a `BetaScreenshotResult` holding base64 PNG data and `mediaType: "image/png"`, and `cursor_position` resolves to `{ x, y }`. Actions such as `left_click` and `key` return `Promise<void>`; after a `left_click`, Claude reads "Clicked."

```typescript
protected override async screenshot(
  ctx: BetaToolsetCallContext,
  input: BetaComputerScreenshotInput
): Promise<BetaScreenshotResult> {
  return { data: await this.display.pngBase64(), mediaType: "image/png" };
}

protected override async cursor_position(
  ctx: BetaToolsetCallContext,
  input: BetaComputerCursorPositionInput
): Promise<BetaComputerCursorPositionResult> {
  const { x, y } = await this.display.cursor();
  return { x, y };
}
```

`this.display` is your own desktop wrapper. Declare the tools as methods like these, never as arrow-function fields.